**Q: My admin says usage credits are on for our Claude Team org. Do I have to flip some switch before I start, and what does it cost once I'm over?**

There's nothing to prepare. After an Owner or Primary Owner of a Team or seat-based Enterprise organization has enabled usage credits, which cover work beyond your seat's included allowance, you keep using Claude or Claude Code the way you normally do. When you reach your seat's usage limit and choose to continue working, your credit consumption from that point is tracked and billed according to your plan type.

That additional usage is charged at standard API pricing rates. Anthropic can change prices and plans at its discretion.